**Q: I heard that a blood-finding app called HaemoLink was built by just one person using Claude. Is that right, or was there a team behind it?**

That is right, according to Anthropic's Code with Claude session listing. The description of Sumeet Doshi's talk says he shipped HaemoLink "completely solo, with Claude as his build partner." HaemoLink is a mobile app that Doshi made in response to a specific crisis: doctors being unable to find blood. The listing calls it "a real mobile app currently in active pilot with doctors," which means that when the description was written, the app was being piloted with doctors. On the event schedule, Doshi appears with HaemoLink as his affiliation.